Developers who want to decide how thorough or how token-efficient a Claude response is have a dedicated control on the Claude API. The same control takes over from `budget_tokens` for setting thinking depth on new models. Claude Opus 4.5 received it as a beta on November 24, 2025; on February 5, 2026, Claude Opus 4.6 gained support and the beta header requirement ended. It is the effort parameter.